**The open tool call rule**

An open tool call is one whose result has not yet appeared in the messages being sent. Keep-tail compaction on the Claude API (beta header `compact-2026-09-04`), which splits a history into older turns to summarize and recent turns to keep, needs a cut that leaves no call open. Each tool call and its result belong on the same side, either both summarized or both kept. The API rejects a compaction request when its messages end in an `assistant` turn whose tool call still lacks a result.